Haiku 5.5 subagents, separate Messages API requests sent in parallel, returned three claim-record lookups in 1.5 seconds in the Claude Cookbook's latency demo of November 2026. Opus 5.5 needed 6.8 seconds to answer the same three questions one after another. The gap came from two things: the requests ran side by side, and they ran on a faster model. The final decision by the Opus 5.5 orchestrator was slower with subagents, at 4.2 seconds against 3.1 seconds without them. All requests used low effort, and the timings depend on service conditions.